For authentication, OAuth 2.1 with PKCE is the method named in the Claude marketplace listing of a server that lets AI agents search travel eSIM plans and help users purchase them. The version given is 2.1 specifically, and it is paired with PKCE. The server that supports this combination is the Saily MCP server, the plugin for the eSIM store Saily.